# Worked example: reading one `claude_code.plugin_loaded` event

Suppose a monitoring backend receives this OpenTelemetry event from a Claude Code session. The values are illustrative, and only some attributes are shown.

```text
event.name          "plugin_loaded"
plugin.name         "third-party"
marketplace.name    "third-party"
plugin.scope        "community"
host_owned_mcp      false
skill_path_count    2
command_path_count  1
agent_path_count    0
safe_mode           "true"
```

**Identity.** Both names read `"third-party"`, which is what Claude Code reports for a plugin outside the official marketplace and built-in bundle when `OTEL_LOG_TOOL_DETAILS=1` is not set. No `plugin.version` appears, because a version is sent only when the name is unredacted and the manifest declares one.

**Provenance.** `plugin.scope` is the plugin's provenance category. This one is `"community"`, and the other possible values are `"official"`, `"org"`, `"user-local"` and `"default-bundle"`.

**Contents.** The plugin declares two skill directories, one command directory and no agent directories. The full event also carries `has_hooks`, which tells whether the plugin contributes hooks through hook configuration or as a mod, and `has_mcp`, which tells whether it contributes MCP servers. `host_owned_mcp` would be `true` if the SDK host managed this plugin's MCP connections and Claude Code had skipped reading its MCP server configuration.

**Did it load?** The event cannot confirm that. `safe_mode` is `"true"`, so the session was started with `--safe-mode`, where the event fires even for plugins that don't load. Exclude such rows from a count of running plugins. Claude Code v2.1.169 or later is required for the `safe_mode` attribute.